Resuming a Claude Code conversation through the TypeScript Agent SDK can be refused at startup. When no conversation can be found to load for the given session ID, Agent SDK v0.3.334 or later reports `resume_target_not_found` in the result's `startup_failure_reason` field. When the conversation that you want to resume or continue is currently running as a background session, that field, which itself needs Agent SDK v0.3.274 or later, holds `session_held_by_background`.